A release manager's company plugin asks for confirmation before certain tool calls, and he needs to know whether auto mode or an employee's plugin can skip that step. In Claude Code, an ask that a hook makes names the plugin in the `plugin` field. That name is the engine's word, never the hook's, and no classifier's allow settles such an ask. The sec-default mod covers the second route. When it suspects a rewrite on `tool.check`, it runs the dispatch again past the user tier, where the plugins a person installs sit. That run holds no person's plugin, so a plugin named there must be a built-in or an organization's. The company plugin's ask holds, and a person's plugin neither allows it nor rewords it.